**A security reviewer's four questions about self-hosted Claude Managed Agents**

*What starts listening when the egress gateway is enabled?*
The gateway carries sandbox traffic to public hosts. With `egress.gateway_enabled: true`, the server has a second listener that serves only the gateway. `egress.gateway_listen` sets its address. Left at the default of `:8410`, it listens on every interface. Three settings have no default and must be supplied: `egress.gateway_key_file`, the file with the key that the gateway presents to the server; `egress.ca_cert_file`, the PEM certificate of the gateway's certificate authority; and `egress.gateway_proxy_address`, the `host:port` at which sandboxes reach the gateway's proxy port.

*Does an agent token prove that a person approved a tool call?*
No. An agent token is signed by the server when agent identity is on. The token of a tool call can carry `actor_sub`, the subject of the caller that created the session, and `actor_iss`, the `issuer_url` of the `auth.issuers` entry through which that caller signed in. Neither claim means approval. The server adds them according to `agent_identity.actor.enabled`, which is `true` by default.

*If a public key appears in `agent_identity.published_key_files`, is the server signing with it?*
Not for that reason. The setting adds PEM public keys to the key set and is meant for rotating the signing key. The key that signs is the one named by `key_file`, `key_secret`, or `kms_key`. A review should also confirm that every URL serving the keys received the updated key set after the last key change.

*How long can a token be used after it is sent?*
Until its `exp` claim. `agent_identity.token_lifetime` sets the time from `iat` to `exp`. It is `5m` by default, at most `15m`, and at least `1m` longer than `limits.mcp_call_timeout`.